The identity token in Claude Tag's Federated agent access doesn't name the person who asked. Where Claude can use a federated connection, it can use it for anyone it answers in that channel, including guests and people from the other company in a Slack Connect channel. Grant that channel's agent only the access you'd give everyone in the channel. In public channels shared across workspaces, sessions in other channels can use the same agent ID, so the access has to suit everyone in those channels too.